Tomasz maintains a FHIR patient search in Python. After fetching a batch of ten rows, his code cannot tell whether an eleventh exists, so it sometimes offers a link to an empty batch.

The Python example in the pagination reference of the fhir-developer skill, in Anthropic's Claude for Healthcare plugin, solves this by asking for one row more than it needs. Here `_count` is the page size and `_offset` is the starting index:

```python
# Query with limit + 1 to detect if there are more results
results = db.query_patients(name=name, limit=_count + 1, offset=_offset)
has_more = len(results) > _count
results = results[:_count]  # Trim to requested count
```

If the extra row comes back, the length exceeds `_count` and `has_more` is true. The slice `results[:_count]` then trims the list, so the client still receives only the number of results it requested.